Sessions started by Claude Code's Remote Control do not necessarily receive a flag typed between `claude` and `remote-control`. When a flag in that position fails to pass through to those sessions, Claude Code names it in a command-line message that reads `` `<flag>` before `remote-control` is not carried over to the sessions Remote Control starts ``.